**Decision guide: adding code to the `anthropic` Ruby gem**

The CLAUDE.md guide in anthropic-sdk-ruby notes that a review usually begins with "How do we already do this elsewhere?" These questions help a contributor answer it ahead of time.

**Does the code read a value that may be either a hash or a model?** Send the read through `Runner#read_field`.

**Does it serialize a tool or need a tool's API name?** Use `Helpers::Messages.distill_input_schema_models!` and `tool_api_name`.

**Does it add a new response path?** That path has to thread through the `unwrap` step, `parse_input_schemas!`, where structured-output parsing happens.

**Does it depend on an optional gem?** Follow the lazy `require` in the Vertex client.

**Does it compile only after loosening types?** Downgrading a `# typed:` sigil, changing a signature to `T.anything`/`untyped` or comparing enum values as bare strings is sometimes unavoidable. More often it signals a need to restructure, since the guide ranks type safety first. Narrow by class, keep the `@param`/`@return` tags and the rbi/rbs types exact, and let the converters coerce values.

**Does it expose something new to users?** A `BaseTool` DSL keyword, a constructor option and an env-var name are all new public surface. A maintainer decides on those, and they don't ride along inside a fix.

**Does it need documentation?** Write it for platform.claude.com/docs. `README.md` takes no documentation, no links to individual docs pages and no links to Markdown guides in the repository. It is limited to installation, a first request and the requirements, with a single link to the docs site.